**The opening seconds of a Claude API response**

Between sending a request and seeing an answer, an application passes two milestones. They have different causes, so they respond to different changes.

The earlier milestone is the first token. The interval leading to it, time to first token (TTFT), ends as soon as the response starts, and a response that begins with thinking has started. TTFT has two components: a floor that depends on the model, and the time needed to read whichever part of the prompt is not cached.

This composition explains why caching attracts attention in latency work: the uncached portion of the prompt is what must be read before anything comes back. It does not follow that caching produces a noticeable result. The seconds saved can be too few to detect, and only a measurement on the actual workload shows whether they are.

The later milestone is the first output that a person or the application can use. When the model thinks first, this output waits for the thinking to finish, and time to first visible output can then fall many seconds behind TTFT. The display setting chosen for thinking cannot bring usable output ahead of that point, although a display setting can hold back the first text.

Changes aimed at these opening seconds sometimes backfire. A prefetch can postpone the first token. A smaller model, chosen for speed, can complete its work later. The approximate equation for task time (calls × time to first token + output tokens ÷ output speed + everything else) is first-order and reveals neither outcome. It ranks candidate changes, and timing them decides which ones helped.